**Giving staff a starter set they may decline**

A newsroom's IT lead emails install instructions for the editorial plugins to every new reporter. He wants the plugins to arrive on their own, while leaving reporters free to remove any they dislike.

Claude Desktop on 3P (third-party deployment) handles this with the `installationPreference` field of an `allowedPluginMarketplaces` entry, a managed-configuration key available since 1.17377.1. It has four values:

- `available`, the default, lets users add plugins themselves.
- `auto_install` ("Added by default") installs the plugins, including ones added later. A removed plugin stays removed.
- `required` reinstalls at every sync.
- `by_plugin` sets the choice for each plugin in the entry's `plugins` field.

His goal matches `auto_install`. If the marketplace is on a public host, `auto_install` and `required` need a pin: a full commit SHA in `ref`, or `manifestSha256` for a `url` marketplace.